# Lab: a Python handler for tool search events in a Claude stream

The tool search tool on the Claude Messages API supports streaming. This lab builds a handler that receives each event's parsed `data` payload as a Python dict and prints every regex search with its results.

A search produces three kinds of event. First, `content_block_start` introduces a `server_tool_use` block whose ID begins with `srvtoolu_` and whose name is, for this lab, `tool_search_tool_regex`. Next, `content_block_delta` events carry an `input_json_delta`, with the pattern in `partial_json`, for example `{"pattern":"weather"}`. Finally, a second `content_block_start` delivers a `tool_search_tool_result` block.

```python
ids, inputs = {}, {}

def handle(event):
    if event["type"] == "content_block_start":
        block = event["content_block"]
        if (block["type"] == "server_tool_use"
                and block["name"] == "tool_search_tool_regex"):
            ids[event["index"]] = block["id"]
            inputs[block["id"]] = ""
        elif block["type"] == "tool_search_tool_result":
            content = block["content"]
            if content["type"] == "tool_search_tool_search_result":
                names = [r["tool_name"] for r in content["tool_references"]]
                print(inputs.get(block["tool_use_id"]), names)
    elif event["type"] == "content_block_delta" and event["index"] in ids:
        if event["delta"]["type"] == "input_json_delta":
            inputs[ids[event["index"]]] += event["delta"]["partial_json"]
```

The lookup works because the result's `tool_use_id` equals the ID of the `srvtoolu_...` call. An entry such as `{"type": "tool_reference", "tool_name": "get_weather"}` prints as `get_weather`. The check on the content type skips failed searches, whose content has type `tool_search_tool_result_error`.

Expect a gap between the pattern and the results, since the stream pauses during the search. Claude then continues with the discovered tools. For work that needs no live output, the tool search tool can also go into Message Batches API requests.